A Claude Console account, created at https://platform.claude.com/, is the starting requirement for calling the Claude API. Add one credential to it: a sign-in with the `ant` command-line tool, or an API key. Python developers then install the Anthropic Python SDK, the `anthropic` package, which the Claude Platform quickstart puts in a virtual environment:

```bash
python3 -m venv .venv && source .venv/bin/activate
pip install anthropic
```